A marketing manager sits next to the sales team and assumes that the assistant her colleagues talk about only covers selling. She runs campaigns, and a coworker handles the company's business-to-business storefront. Both ask whether anything in the new release is meant for them.

The answer lies in the skills that ship with Salesforce in Claude, the Claude plugin for working with Salesforce. Before general availability, the plugin carried sales skills built by Salesforce. The general availability release, announced on the claude.com changelog, added skills in three more areas: Marketing, Revenue Cloud, and B2B Commerce. The Marketing skills match her field, and the B2B Commerce skills match her coworker's. These new skills sit alongside the Salesforce-built sales skills. The plugin is offered on Claude Team and Enterprise plans, and users add it from Customize > Plugins once an admin has connected Salesforce.